**`ANTHROPIC_WORKSPACE_ID` and `--workspace-id` on Anthropic-managed Google Cloud**

`ANTHROPIC_WORKSPACE_ID` and the `--workspace-id` flag make the `ant` CLI send a header that Claude Models on Google Cloud (Anthropic managed) refuses. With this platform, unset the variable and leave the flag out. The workspace is named instead with `ANTHROPIC_GOOGLE_CLOUD_WORKSPACE_ID` or `--google-cloud-workspace-id`, on `ant` 1.43.0 or later.

```bash
unset ANTHROPIC_WORKSPACE_ID
export ANTHROPIC_GOOGLE_CLOUD_WORKSPACE_ID="wrkspc_..."
```